A data engineer lives in VS Code and has only the Claude Code extension installed. His agency's rollout email says to sign in to Claude for Government from a terminal and to check that his version is recent enough.

He needs to handle two copies of Claude Code, which is in early access in Claude for Government. Extension users who sign in through the gateway (the agency's **Cloud gateway** sign-in) in a terminal need the standalone command-line tool. Running `claude --version` shows its version, which must be 2.1.336 or later.

The extension runs a copy of Claude Code as well. That copy follows the managed settings that administrators deployed to the device, and it must also meet the 2.1.336 minimum. To find the version of the copy that the extension bundles, he opens VS Code's **Extensions** view and reads the extension's version number, which is the same number.